Tenants of a coworking space book rooms through an agent whose remembered preferences now contradict each other. The founder, who also writes the code, has heard that Claude can review old conversations and clean such notes up. Before promising this to members, she wants to know where it lives and how mature it is.

The capability is called dreams. A dream reads an agent's memory store together with 1 to 100 past sessions and produces a separate, reorganized store. Dreams belong to the Managed Agents API on the Claude API, where their status is research preview, on select models. Access is requested at https://claude.com/form/claude-managed-agents. Two beta headers are listed as required: `managed-agents-2026-04-01` and `dreaming-2026-04-21`. The first does not grant access to dreams on its own, and the SDK sets the right header on each call.